**Running tools one step at a time with the Claude Messages API**

Code written to handle a single tool call per response can be surprised, because without extra settings a response may carry more than one `tool_use` block, each describing a separate call. To cap the count at one, or zero when Claude answers directly, keep the `auto` type and add a flag. The flag goes inside `tool_choice`, and its name is `disable_parallel_tool_use`:

```json
{ "tool_choice": { "type": "auto", "disable_parallel_tool_use": true } }
```